An `@` sign in an old Haiku model string points to Google Cloud. A search limited to the hyphenated `claude-3-5-haiku-20241022` won't match `claude-3-5-haiku@20241022`, the Claude Haiku 3.5 ID on Claude Models on Google Cloud (Google managed), so look for both when migrating. The replacement on that platform has no `@` and no date: Claude Haiku 5.5 is called with `claude-haiku-5-5`.